A game studio's nightly script copies each employee's monthly Claude allowance from a budgeting spreadsheet into its Claude Enterprise organization. Worried about duplicates, the developer plans to look up any existing cap, delete it, and then create a new one.

Those extra steps are unnecessary with the Spend Limits API. `POST /v1/organizations/spend_limits` sets a per-user override, meaning a spend limit for one member that applies in place of an inherited default. The operation is an upsert keyed on `(scope, period)`: when the user already has a limit for that period, the new value overwrites it in place. The script can therefore send one request per person, whether or not an override exists.

The request needs an Enterprise Admin API key with the `write:spend_limits` scope. The API is limited to Claude Enterprise organizations and is not available to Claude Console organizations.